A brand protection manager at a coffee roaster thinks a rival's demand letter overreaches. The company's attorney agrees that they should push back in writing, and the manager would rather not retype the whole background.

The `/ip-legal:cease-desist` skill, in the ip-legal plugin of Anthropic's claude-for-legal repository, covers this case. Its receive mode triages an incoming cease-and-desist letter. When the recommendation is to respond firmly and the user confirms it, the skill tells Claude to hand off to its drafting mode, with the context pre-populated as a response letter:

```
/ip-legal:cease-desist --send
```

The handoff triggers the send-mode gate anew. That gate is the check that runs before any final draft is written to disk, and it surfaces the approver and any automatic escalations from the approval matrix in the user's practice profile. The roaster's reply therefore passes through the same gate as any other outgoing letter.